**Seeing which vaults exist, then adding another**

Before setting up new credential storage in Claude Managed Agents (beta), a developer may want to see which vaults, the stores of Anthropic-managed credentials, are already there. A `GET` to `/v1/vaults` lists them:

```bash
curl https://api.anthropic.com/v1/vaults \
  -H "x-api-key: $ANTHROPIC_API_KEY" \
  -H "anthropic-version: 2026-10-21" \
  -H "anthropic-beta: managed-agents-2026-04-01"
```

If none of them fits, a `POST` to that same path creates one. The listing operation is named ListVaults, and the creating operation is named CreateVault.